# Code review: a sensor summary script using the Python Agent SDK

The submitted fragment streams input to Claude Code through `ClaudeSDKClient`:

```python
async def message_stream():
    yield {"type": "user", "message": {"role": "user", "content": "Analyze these readings:"}}
    yield {"type": "user", "message": {"role": "user", "content": "Temperature: 25°C"}}

options = ClaudeAgentOptions(allowed_tools=["Bash"], permission_mode="acceptEdits")

async with ClaudeSDKClient(options=options) as client:
    await client.query(message_stream())
    async for message in client.receive_response():
        if isinstance(message, AssistantMessage):
            print(message)
            break
```

**Correct as written.** Configuration reaches the client properly, as a `ClaudeAgentOptions` object passed through `options=`. The yielded dicts also have the right shape, with an outer `"type": "user"` and an inner `"message"` carrying `role` and `content`.

**Change 1: merge the two yields.** Claude Code starts answering as soon as the first message from the generator arrives, without waiting for the rest. `receive_response()` then ends at the `ResultMessage` that closes that first response. The instruction and the reading must travel in one message if Claude is to read both before it answers.

**Change 2: remove `break`.** Exiting a message loop early can cause asyncio cleanup issues. Let the iteration complete, and set a flag if only the first reply matters.

**Change 3: print text, not the object.** An `AssistantMessage` holds blocks in `message.content`. Import `TextBlock` from `claude_agent_sdk` alongside `AssistantMessage`, and print `block.text` for blocks of that type.

```python
async def message_stream():
    yield {
        "type": "user",
        "message": {"role": "user", "content": "Analyze these readings: Temperature: 25°C"},
    }

async with ClaudeSDKClient(options=options) as client:
    await client.query(message_stream())
    found = False
    async for message in client.receive_response():
        if isinstance(message, AssistantMessage) and not found:
            for block in message.content:
                if isinstance(block, TextBlock):
                    print(block.text)
                    found = True
```

To run the fragment, wrap the `async with` block in `async def main()` and call `asyncio.run(main())`.